**Alternatives to `auth: {}` on a Claude apps gateway Bedrock upstream**

*Our host has no IAM role attached. What other credentials can a `bedrock` upstream in the Claude apps gateway take?*

Besides `auth: {}`, which uses the AWS default credential chain, you can set explicit credentials in `gateway.yaml` with `${VAR}` expansion, which reads environment variables at boot:

```yaml
auth:
  aws_access_key_id: ${AWS_AKID}
  aws_secret_access_key: ${AWS_SK}
  aws_session_token: ${AWS_ST}
```

A Bedrock API bearer token also works:

```yaml
auth:
  aws_bearer_token: ${AWS_BEARER_TOKEN}
```

Another route is to pass the `AWS_ACCESS_KEY_ID`, `AWS_SECRET_ACCESS_KEY`, and `AWS_SESSION_TOKEN` environment variables. After rotating a key or token given in `auth`, restart the gateway, because it reads them at startup. For production, give the gateway pod an IAM role instead of embedding static keys in a container image.